**Q: With content capture switched off, Cowork's OpenTelemetry events are anonymous, aren't they?**

They are not. Claude Cowork's OpenTelemetry events include three things whatever the content capture setting (the `otlpContentCapture` device policy): user email addresses, the paths of connected folders, and API error messages.

The error messages deserve attention, because an API error message can sometimes repeat part of the request that caused it. Some request content can therefore reach your collector even when events are otherwise metadata only. If that's a concern for your organization, filter or redact at your collector. OpenTelemetry monitoring for Cowork is available on Team and Enterprise plans.